Claude Opus 5.5 pricing has five rates, each per million tokens (MTok), with three of them belonging to prompt caching:

| Item | Price / MTok |
| :-- | :-- |
| Input | $4 |
| Output | $20 |
| 5-minute cache write | $5 |
| 1-hour cache write | $8 |
| Cache read | $0.20 |

Requests sent to Claude Opus 5.5 through the Batch API receive a 50% discount, which covers both input and output.